An append-only transcript, one where earlier messages are never edited, prevents the Claude API's 400 `Invalid signature in thinking block`. That error applies to Claude Fable 5.2, Mythos 5.2, Opus 5.6 and Sonnet 5.6 on every account, and to Claude Fable 5.1, Mythos 5.1, Opus 5.5, Sonnet 5.5 and Haiku 5.5 with preserved thinking. Four techniques replace edits: mid-conversation `role: "system"` or tool-change messages, turn-scoped `clear_at` reminders that are never deleted, server-side context editing, and summary-only compaction.